An untested path is enough to fail the compatibility check for Anthropic's Terraform provider: it is recorded as a finding of kind `uncovered`, and any finding produces exit code 1. Exit code 0 requires two things together, namely that each settable path of the old checkout (OLD) was tested and that the new checkout (NEW) does no worse. Exit code 2 is different from both, since it signals that the tool could not run. These are the exit codes of `tfcompat` in the anthropics/terraform-provider-anthropic repository.